A person deciding whether to let Claude run a tool inside an MCP App has several things to read. The prompt identifies the connector and the tool. It also makes available the values Claude intends to send, the inputs the tool accepts, and the developer's `description`, so that text reaches users as well as Claude. A readable label such as "Add item" comes from the app tool's `title` field, and a tool that sets no `title` is labeled with its `name`, for example `add_item`.